Fixing a typo in a user's first message and then continuing the chat counts as editing an earlier turn. With Claude Opus 5.6, such an edit can cause a 400 error if the same Messages API request also returns the model's `thinking` blocks from prior responses. Before migrating to `claude-opus-5-6`, find any code that alters past turns. The history requirement is that earlier turns stay as they were whenever thinking blocks are sent back.